**Should I turn on retention to clear a Claude Mythos 404?**

*A colleague says a 404 from a Claude Mythos model always means data retention is off, so I should just enable it. We currently have legacy zero data retention. Go ahead?*

Wait until you've confirmed your access. On the Claude API, a 404 `not_found_error` from a Claude Mythos model has two possible meanings. One is that the model requires 30-day data retention and your legacy zero data retention (Legacy ZDR) arrangement doesn't cover it. The other is that you don't have access to the model. Ask your account team to confirm your access before you turn on retention. The order matters because enabling 30-day retention on a workspace covers that workspace's requests to every model, not only the Mythos requests.